**Who does what: dividing the network work for an MCP tunnel**

Preparing a network for a Claude Enterprise MCP tunnel usually touches several people. The split below is one example. Only the Owner's task is tied to a specific role.

**The engineer deploying the tunnel stack** explains what it connects to. The tunnel client, `tunnel-client`, calls Anthropic's relay hostnames. The setup component, `setup`, calls `api.anthropic.com`. The stack's proxy, `mcp-proxy`, calls your MCP servers. The stack also needs DNS, and it asks for no inbound rules.

**The person installing or upgrading** needs two more paths on 443 TCP. Ahead of the change, cosign verification reaches `us-docker.pkg.dev` and `tuf-repo-cdn.sigstore.dev`. During the change, Helm, the cluster nodes, and Docker reach `us-docker.pkg.dev` or the company's own registry mirror.

**The firewall administrator**, on a network that filters by IP address, allows outbound TCP 443 to Anthropic. The correct ranges appear under the inbound label on Anthropic's IP addresses page, despite the rule's outbound direction.

**An Owner or Primary Owner** acts if the organization has a Claude IP allowlist. That allowlist governs connect tokens as well as setup tokens, so the Owner enters the egress address of every cluster, host, or forward proxy involved.

**The forward proxy administrator** has two extra duties when the proxy intercepts TLS and the organization uses Tenant Restrictions. Interception of `api.anthropic.com` must stay on, even where the tunnel client is exempted, and the organization that owns the tunnel must be on the Tenant Restrictions list.